How does an assistant know which sale an email belongs to when nobody names it? A wedding photographer with dozens of open bookings in HubSpot asks this because she worries that a note will land on the wrong couple's record.

The crm-autopilot skill in Anthropic's small-business plugin shows the method in its log-email example. Claude first looks up the external contact's email address in HubSpot, then finds the open deals associated to that contact.

In the example's sample data, looking up `sarah.lin@acme.com` returns an existing contact, Sarah Lin of Acme Corp. She has exactly one open deal, "Acme Q2 Expansion," so the match is unambiguous and no fuzzy match, meaning an approximate one, is needed. That certainty depends on there being a single open deal. For the photographer, a client associated to one open deal fits the same case.